**Q: I ran `claude --plugin-dir ./plugins` and one of my plugins is missing. No error, nothing. Why the silence?**

Skipping without an error is the expected behavior. When `--plugin-dir` points at a folder of plugins, which requires Claude Code v2.1.265 or later, a subfolder loads as a separate plugin only if all of these are true:

- It is an immediate subfolder of the folder you passed.
- It contains a manifest at `.claude-plugin/plugin.json`.
- Its name doesn't start with `.`.

Everything else in the folder is skipped, and Claude Code reports no error for it. Check the missing plugin's subfolder name and its manifest. A subfolder such as `plugins/.draft`, or one with skills but no `plugin.json`, won't load.